**Managed keys for Claude Desktop: one location per device**

Managed keys are the Claude Desktop configuration settings that an organization pushes to devices through MDM. On macOS and Windows, all of a device's managed keys belong in a single location, and the machine location is the preferred one. For a Mac that means the machine profile at `/Library/Managed Preferences/com.anthropic.claudefordesktop.plist`, and for a Windows PC it means machine policy at `HKLM\SOFTWARE\Policies\Claude`.